**Q: Which kinds of products are Claude API user profiles meant for? I'd like to compare them with what I'm building.**

Look for products where your customers, known as end customers, use Claude through your product or platform. One typical case is a support chatbot that your app's users talk to. Another is reselling API access to developers, for example through a gateway. The first serves app users and the second serves programmers, but in both the customers' requests arrive under your organization. User profiles let Anthropic tell each end customer's traffic apart from your own usage and from other customers' traffic. By contrast, if only your own company uses Claude, you don't need them.